**Moderated content analysis: what to track in production**

Analysis of moderated content is a recommended practice for content moderation systems that run on Claude in production. It means keeping track of which types of content the system flags. That record serves two purposes: it helps a team identify trends, and it points to potential areas for improvement. Anthropic lists it alongside two other practices for deployed Claude moderation, which are giving users clear feedback and continuously evaluating performance with metrics such as precision and recall.